REVIEW.md in the anthropics/anthropic-cli repository has a rule about interactive features of the `ant` CLI. Reviewers report as Important a new prompt, full-screen view or browser launch that has no route for a script. The file defines that route as one of two things: a flag that skips the interactive step, or an error that names the alternative.